`/matter-close` is a skill in the litigation-legal plugin, which lives in Anthropic's claude-for-legal GitHub repository and supports in-house litigation counsel managing a portfolio of matters. The skill closes one litigation matter. It captures the outcome, the final exposure and the lessons learned, and then archives the matter out of the active portfolio without deleting its record. The command requires one argument, the slug that identifies the matter, and its frontmatter shows this as `argument-hint: "[slug]"`.